**Q: JAKALA + Claude: what changed for clients? Numbers, please.**

Anthropic's case study on JAKALA, the Milan-based data and AI company, reports two client-side results. Both apply to accounts running JAKALA's hybrid agent model, in which Claude-based agents propose actions and a human team reviews, approves, and executes them.

First, the campaign-optimization cycle on those accounts fell to under 24 hours, from 5–7 working days before. Second, client satisfaction scores on hybrid-managed accounts went up 35–40%, measured through structured client feedback cycles. These figures describe the accounts on the hybrid model, not every JAKALA account.